**Exporting `ANTHROPIC_CUSTOM_HEADERS`**

`ANTHROPIC_CUSTOM_HEADERS` is the environment variable that adds HTTP headers to Claude API requests from the latest version of the `ant` CLI, and `ant` is not its only reader. If you export the variable, other programs in the same terminal that read it send those headers too. Claude Code is one such program, and so are programs that use the SDK.